Tracing settings given to an Anthropic Python SDK client, such as its `tracer_provider` or `traces` values, are dropped from a client copy when the copy receives a dict with only the new key. Carrying them over means starting from `client.open_telemetry` and spreading it with `**`. The cause is `with_options(open_telemetry=...)`, which swaps in the entire OpenTelemetry option with no merging.

```python
# Replaces everything: earlier open_telemetry settings are not carried over
partial = client.with_options(open_telemetry={"conversation_id": "conv_42"})

# Keeps the earlier settings
complete = client.with_options(
    open_telemetry={**client.open_telemetry, "conversation_id": "conv_42"}
)
```